**Q: I lead a platform team. If every engineer has several Claude Code sessions going, where does control come from, and who is on record for what a session did?**

According to Anthropic's AI-native SDLC playbook of August 21, 2026, more sessions mean more output, so the controls have to come from configuration in the repo. Two kinds are named: hooks, which are deterministic checks that run on each matching action and can block it, and permission settings. Kept in the repo, both apply to all sessions. On the question of record, the playbook says that what a session does is logged and attributed to the engineer who ran it.